Before writing `claude-mythos-5` or any other Claude model ID into new code, a developer may want to confirm where that model stands in its lifecycle. For Claude Mythos 5 the status is "Active (verification required)", even though Claude Mythos 5.2 is the current Mythos model. Claude Platform keeps this kind of status for all of its models in one place. The page is titled "Model deprecations", and its address is https://platform.claude.com/docs/en/about-claude/model-deprecations.